OpenTelemetry spans on Claude Platform are described by three things: their names, their parent and child spans, and their attributes. The span reference at `https://platform.claude.com/docs/en/api/opentelemetry/spans.md` lists all three. To learn about one particular span, look it up there by name and read the attributes given for it.